Quality assurance was sped up "to an unprecedented speed" with Claude's help, in the words of development teams quoted in an Anthropic case study. At the same company, SQL query writing and the automation of routine data processing are tasks that analysts hand to Claude. These technical uses belong to IG Group, the online trading and financial services company that deployed Claude for Work.